A design studio invited a freelance illustrator into a project channel in Slack as a guest. Soon afterward, Noor noticed that Claude's new threads there lacked the image tool the studio's setup script installs, and nothing an Owner selected brought it back.

This is expected in Claude Tag. In a channel where Claude runs with channel-only access because a guest is present, sessions run on the standard environment. That holds regardless of the channel's **Environment** setting, any matching channel rule, the workspace setting, the **Slack** page setting, or the organization's default environment. An environment is what adds a setup script, environment variables, and a network access level to Claude's sandbox, so those additions are absent here.

Changing the pickers won't help Noor. Work that needs the studio's tool belongs in a channel where Claude isn't running with channel-only access.